One difference to notice when going from Claude Sonnet 4.6 to Claude Sonnet 5.6 concerns whether thinking is permanently active. Both let the model choose how much to think under the guidance of effort, as Claude Haiku 5.5 does too. Neither Sonnet 4.6 nor Haiku 5.5 is described as having the mode on at all times. Sonnet 5.6 is, along with Claude Opus 5.6 and Claude Fable 5.2, and the label for those three reads "Adaptive (always on)".